**Lever search order**

The lever search order is the sequence that `/claude-api hillclimb` follows when reducing a Claude app's cost is the objective itself, as opposed to a mere cap on what the loop spends:

1. Caching health
2. Prompt audit
3. Model × effort staircase walk
4. Prompt climb on the frozen model
5. Down-left re-probe
6. Registered joint confirm

Caching is checked before anything else, the prompt climb waits until the model is frozen, and the joint confirm closes the search.